A furniture retailer's engineer is sketching the smallest loop that can run a slow catalog deploy and show the assistant's replies. She needs to decide which events deserve a branch.

Four event types are enough for a basic async tools client in Claude Managed Agents (beta, `managed-agents-2026-04-01`): the tool call, the agent's text, the idle status and termination. In Python, where `deploy` runs the tool and sends its result:

```python
for event in stream:
    match event.type:
        case "agent.custom_tool_use" if event.name == "deploy":
            threading.Thread(target=deploy, args=(event.id, event.input)).start()
        case "agent.message":
            for block in event.content:
                if block.type == "text":
                    print(block.text)
        case "session.status_idle":
            if event.stop_reason.type != "requires_action":
                print(f"Session idle: {event.stop_reason.type}")
                break
        case "session.status_terminated":
            break
```

The loop continues at `requires_action` because a call still waits on the client. It never checks permission outcomes, so it fits only tools on `always_allow`.